**Should I answer every listed tool call when I reconnect to a paused Managed Agents session?**

*Our recovery code loops over all the IDs and executes each tool. Any we ought to leave alone?*

Yes, some should be skipped. In Claude Managed Agents (beta), `stop_reason.event_ids` on the latest `session.status_idle` event gives you the calls to answer, but check each call's session thread first. Leave the call alone in either of these cases:

- The thread has terminated.
- The thread already shows an `agent.tool_result` or a `user.custom_tool_result` for that call, and you weren't the one who sent it.

Put both checks ahead of the step that runs the tool. Also look for an earlier confirmation of yours before sending another, since approved calls still display `ask`.